**Q: My understanding is that Claude for Legal only checks regulatory feeds on a schedule, so I have to wait for the Monday digest. Is that right?**

No. The `regulatory-legal` plugin in Anthropic's Claude for Legal checks regulatory feeds in two ways. The one you are describing is the Reg Feed Watcher, a scheduled agent that polls the feeds and writes the Monday-morning digest. The other is the On-demand Reg Check, which checks the feeds immediately and reports what is new since the last check:

```
/regulatory-legal:reg-feed-watcher
```

The names can confuse people. The command contains "reg-feed-watcher", but typing it runs the On-demand Reg Check, while the agent named Reg Feed Watcher runs on its schedule.